`LanguageModelError.unsupportedGenerationGuide` is the error that Claude for Foundation Models, a beta Swift package, throws when you request structured output from a model whose capabilities do not include it. The package raises the error rather than silently degrading. Each `ClaudeModel` declares its capabilities, and all of the model constants compiled into the package include structured output.